**I thought a Managed Agents session budget could only go up. Can I tighten it mid-session?**

You can move it in either direction. In Claude Managed Agents (beta), a session's `budget` is its cost cap, and UpdateSession (`POST /v1/sessions/{session_id}`) accepts a higher or a lower cap. The condition is that the new value must exceed the list cost the session has already consumed.

Budget amounts are in cents, so "500" means $5. Suppose a session has a cap of "2000" ($20) and has consumed $5 of list cost. Lowering the cap to "800" ($8) satisfies the rule. Lowering it to "500" does not, because matching the consumed cost isn't exceeding it. This applies to sessions created with a budget, since one can't be added later.